**Q: Tool search on the Claude API: always cheaper?**

No. Tool search defers tool definitions (marked with `"defer_loading": True`) so that the model has to search for them, and it pays off when tool schemas run to tens of thousands of tokens. If your schemas total only a few hundred tokens, there is nothing worth deferring and the search step just adds tokens. The Claude Cookbook's cost-optimization guide (August 9, 2026) measured the small-schema case on a Sonnet, medium-effort, cached claims agent. Cost rose from about $0.050 to about $0.054 per task, and the two trials scored 8/10 and 9/10, down from 10/10 without it.